**Access gating for self-hosted Claude Managed Agents**

The self-hosted edition of Claude Managed Agents is gated, and access has to be requested. Requests go to your Anthropic account team. Some people are already covered: if a Claude Console organization that you belong to has been granted access, sign in at https://platform.claude.com, switch to that organization, and reload the documentation page that you were trying to read.